A project-scoped install of the `product-legal` plugin can read only files in the current directory, so documents in Downloads, Documents or Dropbox would be out of reach unless moved there. Claude is therefore told to flag this one time when it finds itself working inside a project, and to get the user's decision before proceeding: stay project-scoped, or stop and reinstall user-scoped following QUICKSTART.md. No warning appears when running from the home directory. In Anthropic's anthropics/claude-for-legal repository, this step of `cold-start-interview` is the install scope check.